Every morning Luis, a data engineer at a grocery wholesaler, retypes the same setup command from a sticky note before opening Claude Code. He added a helper server last week and worries that the link disappears unless he sets it up again each day.

The sticky note can go. Luis's helper is an MCP server, a program that gives Claude extra tools or data through the Model Context Protocol. He registered it with:

```bash
claude mcp add [server-name] [command-to-start-server]
```

Once a server has been registered this way, Claude Code automatically connects to it when Claude Code starts up. The MCP client built into Claude Code makes that connection, so Luis only has to launch Claude Code for it to link to his registered server.